**Signing up for Claude and finding your chats**

A new user can register for Claude in either of two ways: by typing in an email address or by choosing **Continue with Google**. Prompts then lead through the rest of registration. People on Claude for Government are the exception, as administrators at their agency handle access. Signing up, opening a new chat, and returning to an old one all happen at claude.ai.